A legal operations specialist is reorganizing how requests reach the privacy team and where files for each matter are kept. The team has also switched document storage, and he wants the AI assistant's settings to match.

Two sections of the practice profile in the privacy-legal plugin, from Anthropic's claude-for-legal repository, hold these details. Workflow covers the intake path, matter workspaces and the policy-monitor sweep cadence, the last being the schedule for `/policy-monitor`, which watches practice against the privacy notice's commitments. Integrations covers the status of document storage, the privacy tool and Slack, along with fallbacks.

His intake and workspace changes therefore belong in Workflow, and the storage change belongs in Integrations. Running `/privacy-legal:customize` brings up both on a map of the profile, each with a one-line summary of its current value.